**Q: With the Video SDK cost calculator in the Zoom plugin, once I cross into a cheaper tier, all my minutes get that cheaper rate, right?**

No. `estimateMonthlyCost(participantMinutes)`, from the minutes-calculation guide in the partner-built Zoom plugin (anthropics/knowledge-work-plugins), uses graduated tiers. Each tier bills only the participant-minutes (the summed session durations of all participants) that fall inside it, at that tier's `pricePerMinute`. The loop breaks when no minutes remain.

```javascript
for (const tier of PRICING_TIERS) {
  const tierMinutes = Math.min(remaining, tier.upTo - previousLimit);
  if (tierMinutes <= 0) break;
  totalCost += tierMinutes * tier.pricePerMinute;
  remaining -= tierMinutes;
  previousLimit = tier.upTo;
}
```

With the guide's example rates, which are not current Zoom pricing, 30,000 minutes cost 10,000 × 0.0050 plus 20,000 × 0.0040, or 130. The function returns `estimatedCost` rounded to two decimals, with `currency: 'USD'`.